**Cleaning up `~/.local/bin/claude` and the installer's `PATH` line**

A shell startup file such as `~/.zshrc` containing the comment `# Added by Claude Code's installer` has a `PATH` line directly under it, and deleting both lines in every such file undoes the installer's `PATH` change. The program files go with two commands:

```bash
rm -f ~/.local/bin/claude
rm -rf ~/.local/share/claude
```

Together these remove the binary and the version files. This is the uninstall procedure for a native installation of Claude Code on macOS, Linux, and WSL.